**Recipe: display, collect and wrap Claude tool input in one Python handler**

This function for the Anthropic Python SDK consumes the `stream` object from `client.messages.stream(...)`. It suits tools with `eager_input_streaming` set to `True` (fine-grained tool streaming, in which the Claude API neither buffers nor validates tool input).

```python
import json

def consume(stream):
    tool_inputs: dict[int, str] = {}
    parsed, failures = {}, {}
    for event in stream:
        match event.type:
            case "content_block_start" if event.content_block.type == "tool_use":
                tool_inputs[event.index] = ""
            case "content_block_delta" if event.delta.type == "input_json_delta":
                print(event.delta.partial_json, end="", flush=True)
                tool_inputs[event.index] += event.delta.partial_json
            case "content_block_stop" if event.index in tool_inputs:
                raw_input = tool_inputs[event.index]
                try:
                    parsed[event.index] = json.loads(raw_input)
                except json.JSONDecodeError:
                    failures[event.index] = json.dumps({"INVALID_JSON": raw_input})
    return parsed, failures
```

**Display.** The `print` line responds to each fragment on arrival. It is independent of assembly: an application can keep that reaction and hand the joining to the SDK's accumulator helper.

**Collect.** `tool_inputs` maps each `event.index` to a growing string. The entry is created when a `tool_use` block starts, extended by every `input_json_delta`, and parsed when the block stops. The `try` is required because valid JSON is not guaranteed.

**Wrap.** Each value in `failures` is ready to serve as the `content` of a `tool_result` with `is_error` set to `true`. Tool result content does not have to be JSON, but placing the raw text under the single key `INVALID_JSON` tells Claude unambiguously what went wrong and retains the original for debugging. `json.dumps` handles the escaping of quotes and other special characters, which is the reason to use a JSON library here and avoid string concatenation.

A strict tool call whose block stays open gets no wrapper. Leave that call out of your next request.